The owner of a member-owned Plugin can share it with one member, with an RBAC Group, or with every member of the organization. To see which of those shares the owner has handed out, latest grant first, a caller sends the GET request below to the Claude platform's organization Plugins API. That endpoint is List Plugin Shares.

```
GET /v1/organizations/plugins/{plugin_id}/shares
```